An immunologist, Dr. Okafor, received a single-cell dataset from a collaborator as an `.h5ad` file. Before planning experiments she wanted a quick look at what kinds of cells were in it, without writing plotting code.

With Claude Science added to Claude, she attaches the `.h5ad` file in a chat and asks which cell types it holds. Claude replies and includes a map of her cells. On a computer she selects that map to open it in the interactive viewer beside the chat. Every dot on the map stands for one cell, and the dots are colored and labeled by cell type. Tabs above the map switch what the color represents, for example to gene or to sample, so she can look at the same cells colored a different way without asking for a new plot.